Tomás, a warehouse operations manager, posted a question about reorder quantities in his team's Slack channel. A minute later he realized he had meant to ask Claude, so he edited the message and typed `@Claude` at the front. Nothing happened: no reaction and no reply.

The silence is expected behavior in Claude Tag, the Claude app for Slack channels and DMs. Claude only picks up mentions from new messages. Editing a message that was already sent to add a mention doesn't trigger a response, however the edit is worded.

Tomás needs to send a new message that includes the mention from the start, for example:

```text
@Claude how many units of packing tape should we reorder this month?
```